Priya joined a small telehealth startup last week and inherited an iPhone app with live video sessions that has started misbehaving. She wants a quick sanity pass before she commits an afternoon to tracing the problem line by line.

The partner-built Zoom plugin in Anthropic's knowledge-work-plugins GitHub repository includes a document for this moment: the Video SDK iOS 5-Minute Preflight Runbook, at `skills/video-sdk/ios/RUNBOOK.md`. Its opening instruction is "Use this before deep debugging." It walks through the integration surface, credentials, lifecycle order, event handling, cleanup, quick probes and a decision tree for a Zoom Video SDK iOS integration.

Priya should understand its status too. The runbook is a recommended operational convention rather than a required skill file, and the skill's entrypoint remains `SKILL.md`.